A password typed while a person controls Claude's browser may or may not be hidden from Claude. The same uncertainty covers card numbers, card security codes, and one-time codes. Anthropic attempts to conceal these values, but the result varies with the construction of each website, which makes it something a person shouldn't count on. This caution concerns the cloud browser, the beta browser hosted on Anthropic's servers and gradually reaching the Pro, Max, and Ultra plans.